`skill_id` holds the identifier of one skill in the `skills` array of a Claude Managed Agents (beta) agent, and `type` states which kind it is. With `type` set to `anthropic`, meaning pre-built, the identifier is a short name such as `xlsx`. With `custom`, meaning workspace-authored, it is the `skill_*` ID returned at creation. Java uses `skillId` and PHP uses `skillID`, while C# and Go use `SkillID` and `Type`.

```python
skills=[{"type": "anthropic", "skill_id": "xlsx"}]
```